The operations manager of a logistics company asks Kwame, the Entra administrator, what Claude will be able to see once it is linked to staff mail, calendars, and chats.

With the Anthropic-hosted remote Microsoft 365 connector for Claude Desktop on 3P, the admin consent screen answers this. It lists the delegated Microsoft Graph permissions that the connector requests. The read permissions include:

- `User.Read`: the signed-in user's profile
- `Mail.Read`, `Mail.Read.Shared`: mail in the user's and shared mailboxes
- `Calendars.Read`, `Calendars.Read.Shared`: events in the user's and shared calendars
- `Files.Read.All`: OneDrive and SharePoint files the user can access
- `Sites.Read.All`: SharePoint site content the user can access
- `Chat.Read`, `ChatMessage.Read`: Teams chat messages the user can access

The connector also requests `offline_access`, which lets the desktop refresh its token without re-prompting. Kwame adds that the same screen lists write permissions, and accepting approves those as well.